**On the Admin keys page in the Claude Console I can't find any way to pick scopes, and our compliance key isn't listed. Wrong page?**

It's the right page for one key type only. `platform.claude.com/keys/admin-keys` lists Console Admin API keys (`sk-ant-admin01-...`) and is where you delete them. Those keys have no selectable scopes, so nothing is missing from your screen.

A Compliance Access Key (`sk-ant-api01-...`) for the Claude Compliance API is managed in claude.ai instead. Open **API** under **Organization settings** (`https://claude.ai/admin-settings/api-access`) and find the **Keys** section. The **Scopes** column there lists each key's scopes, and the same section is where you delete the key.